**Q: Tool names for assets, software and devices in the LogMeIn Resolve connector?**

The LogMeIn Resolve connector for Claude, listed in the Claude marketplace, includes these asset tools:

```
create_asset
create_asset_common_model
create_asset_label
create_asset_location
create_asset_location_details
create_asset_manufacturer
get_asset
delete_asset
```

For software and devices, its tools include:

```
create_software
delete_software
get_device
```

Six of the asset tools begin with `create_asset`, and the other two are `get_asset` and `delete_asset`. Software has a create tool and a delete tool among these, and `get_device` is the device tool. The listing says read actions never change data and creates are for the user to approve. The connector works within the signed-in technician's existing Resolve permissions.